A release engineer sketches a small tool for Claude Code on a whiteboard: a heading, a patch to review, a dropdown, an approve control and a little picture. He needs to know which building block covers each part.

Claude Code mods draw their interface from elements, which fall into five groups by purpose:

- **Show text:** `Text`, `Markdown` and `Link`
- **Show code and changes:** `Code`
- **Arrange elements:** `Box`
- **Take input:** `Button`, `Input` and `Select`
- **Draw pictures:** `Raster`, `Svg`, `Image` and `Client`

His heading is a `Text`, and the patch goes in `Code`. The choice comes from `Select` and the approve control from `Button`. The picture uses one of the four drawing elements, and a `Box` lays everything out. In the VS Code extension, `Code` shows its `source` as plain text, without colors, line numbers or diff shading.